# Briefing: Record-Keeping in the grow-pipeline Skill

**Position in the chain.** `grow-pipeline`, part of Anthropic's Small Business plugin, links four steps: a web-native market read, `lead-finder` for the prospect list, `outreach-composer` for the copy, and `crm-autopilot` for the record. Every handoff needs the owner's approval, and the gates (approval pauses) that belong to each skill remain fully in force inside the chain. This briefing concerns the last step.

**What goes in.** `crm-autopilot` runs in log mode. Its input is every touch, whether sent or only drafted, along with the person, the time, and the touch's place in the sequence.

**What comes out.** Activity is logged against the correct contact and deal. Every open row carries a dated next step, and prospects who have gone quiet are surfaced for the next pass.

**Call recordings.** A Zoom connection brings recorded discovery and sales calls into this logging. The connection is read-only and covers only meetings the owner hosted or attended. Each call to Zoom's recordings list spans a one-month window, so a sweep requests one month at a time instead of a range that Zoom cannot return.

**Limits on CRM changes.**
- Writes to the CRM require approval.
- Creating a contact is announced in advance.
- Deal stage and amount are proposed, never written.
- Nothing is ever deleted.

**No CRM available.** The log is kept in a lightweight spreadsheet, which tells the next run who has already been contacted. The skill describes reaching someone twice with the same opener as "a visible, avoidable mistake."